An application on the Claude API may need to give Claude directions partway through a conversation, around the time a tool returns its output. Putting them in the `tool_result` content risks having Claude regard them as untrusted, because it is trained to view instructions there as possible third-party text. Besides a `user` turn following the result block, models that support the feature accept those directions through a mid-conversation system message.